**Q: I built a profile in Claude Desktop's Setup with the deployment mode on `3p`. Updated laptops behave, but a few older ones keep showing the Claude.ai sign-in option. What's going on?**

Those older laptops read a different key. Setup in Claude Desktop v4.16336.0 (2026-11-03) offered only `deploymentMode`, the key added in that release. Versions before it look only at `disableDeploymentModeChooser`, so a profile that Setup produced with `3p` tells them nothing, and they go on offering Claude.ai sign-in.

The fix for a mixed fleet is to carry both keys in the same profile: leave `deploymentMode` at `3p` and also set `disableDeploymentModeChooser` to `true`. Keep the second key in place until every device has been updated.